**Three judgments compared: hold, data-gap floor and backlog discount**

In `examples/run1-webshop/weather-week.md`, a fictional one-week cycle log from Anthropic's anthropics/oncall-kit repository, a checkout "weather" routine at an invented web shop decides when a status update belongs in the on-call channel. It expresses health as a mood such as `partly_cloudy`, and three of its judgments adjust what it reports.

| Judgment | Situation | Effect on the mood | Outcome in the log |
|---|---|---|---|
| Improvement hold | The computed mood is better than before | Held until a second cycle confirms it | Skip on Tue 15:30, post on Tue 15:50 |
| Data-gap floor | A metrics fetch fails | Kept at its previous level | Skip on Wed 03:20 |
| Backlog discount | A trailing-window metric is still high from an earlier spike while current-health signals are all green | Capped at `partly_cloudy` | Post on Wed 09:40 |

The hold applies in one direction only. A worsening mood is posted immediately through gate 6, while good news waits for confirmation.

The data-gap floor rests on rule 18, which says that a missing signal is not a green signal. When the fetch failed, the routine wrote `data_gaps=["metrics"]` and left the mood at `partly_cloudy`.

The backlog discount separates old trouble from live trouble. With Tuesday's decline spike still draining through the trailing window, the routine set `backlog_discount_applied=true`. The flip of that flag fired gate 6, and the resulting post carried the trigger "elevated numbers are backlog, not live".

All three judgments left a flag in the stored report, and every skip was logged with its reason. The routine posted six times during a week that included a live incident.